**Q: Lots of our shoppers browse without logging in. What happens in Claude Commerce Agents if one of them asks about past orders, and what do I do once they finally sign in?**

Anthropic's backend guide for the anthropics/commerce-agents repository treats a guest as a principal, an identity the session is started with, so you mark the session as a guest. When a read needs an account, such as order history or saved addresses, the backend raises an exception, and your executor subclass turns it into "ask the customer to sign in". Once the guest signs in, start a new session. Note that the example hosts take a demo profile id at session start, which is a stand-in for real sign-in.